**How should I phrase a length limit in a Claude prompt?**

*I keep writing "maximum 100 words" in my Claude API prompts and I'm wondering whether there's a better unit.*

There is: count sentences or paragraphs. A prompt such as "Summarize this customer feedback in 2 sentences" is a more effective strategy than an exact word count or a word ceiling.

The reason lies in how large language models (LLMs) count text. They count tokens instead of words, so a target expressed in words works less well. Rewrite "maximum 100 words" as a sentence limit or a paragraph limit, whichever suits the task. Shorter output also helps latency, because a response with fewer tokens to generate comes back faster.